**Once prompt caching is on, can I stop sending the earlier turns to the Claude API? I thought avoiding the resend was the whole point.**

No, keep sending them. Prompt caching changes how repeated input is priced and leaves the resending in place. Each turn of your agent still includes the system prompt, the tool definitions and all previous turns. Whatever is already in the cache gets billed at the model's cache-read rate in place of the base input rate. That read rate is a small fraction of base input, and it differs by model, so check Anthropic's Pricing page for yours. The savings appear as a lower price on the cached portion of each request. A request with caching enabled carries the same growing conversation as one without it.